"Every Monday, build a spreadsheet of open Linear issues" tells the Claude Managed Agents onboarding flow what the agent does and that a schedule starts it, where another job might be started by a person or an event. From that statement the flow can draft an agent config, suggesting the prebuilt `xlsx` skill and a Linear MCP server. No configuration precedes this input, which is the task description given in the describe step.